**Glossary: Admin API key terms for Claude Enterprise**

**Admin API key.** A credential for the APIs that manage and report on an organization. It can't call Claude; that job belongs to a Developer API key.

**Enterprise Admin API key.** The Admin API key of a Claude Enterprise organization. The Admin API takes it, the Compliance API takes it, and so does any other API named on the Enterprise Admin API key scopes page. Its scopes decide what it reaches.

**Compliance Access Key.** A second name for an Enterprise Admin API key that carries Compliance API scopes and no others.

**Analytics API key.** A second name for an Enterprise Admin API key whose only scope is `read:analytics`.

**Single-organization key.** An informal description of any key newly created in claude.ai. Such a key serves the organization where it was made and no other.

**Centralized Management.** What a parent organization enrolls in before it can create a key that works across all of the organizations under it. Enrollment is one of two conditions; the parent must also include a Claude Enterprise organization. When either condition is unmet, each organization gets its own key.

**Parent-level `read:analytics` key.** A key that reports usage and cost across the parent organization. Centralized Management is the only way to obtain it, and at least one organization under the parent must be on the Claude Enterprise plan. A parent organization owner or admin makes it at https://admin.claude.com/api-keys, under **Identity and access**: click **Create key**, give it a name, and select `read:analytics`.